Persistent memory reaches a Claude Managed Agents session by the same route as uploaded files and GitHub repositories, as one more entry in the session's list of resources. Timing is restricted, though. The entry has to be present in the `resources[]` array passed to `sessions.create`, next to any `file` or `github_repository` entries, and a later `sessions.resources.add()` call won't take it. The resource type is named `memory_store`, and it refers to a memory store, the public beta collection of text documents kept across sessions.